**Claude Code v2.1.347 and connector skills**

Claude Code v2.1.347 or later, installed from the latest release channel, is the update to make when a claude.ai connector lists tools but no skills on an earlier version. Outside that case, a connector or Model Context Protocol (MCP) server that offers tools without skills is a question for its provider: ask whether it serves skills to Claude Code. Anthropic keeps skills turned off for some connectors.